A freelance developer was troubleshooting an assistant she had built for a real estate client. It sometimes picked a tool she did not expect, and she wanted to see the reasoning behind the choice. Anthropic's announcement of May 30, 2024 described a change for developers in her position. During the beta of tool use, the feature that lets Claude interact with external tools and APIs, many developers had used Opus, a model in the Claude 3 family, to build sophisticated user-facing assistants. To enhance that experience, Anthropic said that Opus would now include thinking tags in its outputs, written as the word "thinking" in angle brackets. The stated purpose was to clarify Claude's reasoning and simplify the debugging process for developers, so she could read those tagged passages while investigating.